**Q: The MCP tool behind my task rejected its input. What will my client see when it polls?**

If the call succeeded at the protocol level and the tool reported its own error, the task shows `completed`. SEP-2663, the MCP Tasks Extension proposal created 2026-04-27, gives this example, with the tool result and its `isError: true` flag in the task's `result` field:

```json
{
  "jsonrpc": "2.0",
  "id": 5,
  "result": {
    "resultType": "task",
    "taskId": "786512e2-9e0d-44bd-8f29-789f820fe840",
    "status": "completed",
    "createdAt": "2025-11-25T10:30:00Z",
    "lastUpdatedAt": "2025-11-25T10:40:00Z",
    "ttlMs": 3600000,
    "result": {
      "content": [
        {
          "type": "text",
          "text": "Failed to process request: invalid input"
        }
      ],
      "isError": true
    }
  }
}
```

A `completed` status can therefore still carry a tool error. The current MCP specification is authoritative over this Final SEP.